A developer writing a homework-grading service builds his HTTP requests to the Claude API by hand. He wants an agent that runs students' scripts in a shell and reads their output files, and he is assembling a checklist of what each request has to carry.

Shell and file access come from the agent toolset in Claude Managed Agents, a group of built-in tools that includes `bash` and `read`. The toolset is in beta on every model, and using it requires a beta header, which opens access to features that are not yet part of the standard API. The required value is:

```
managed-agents-2026-04-01
```

This differs from `agent_toolset_20260401`, which is the identifier that enables the full toolset when creating an agent. His checklist needs both: the beta header for access and the toolset identifier in the agent configuration.